**I'm new to all this and I've got a Webull account. If I hook it up to Claude with the Webull plugin, what sort of things can I actually ask? And will I have to keep jumping over to another app?**

According to Webull's listing in the Claude marketplace, you can do all of it without leaving the chat. On the account side, you can ask about balances and positions. For market data, the listing names real-time quotes, historical price bars, K-line charts, and futures and options data. Research questions can cover analyst ratings and price targets. You can also manage your watchlists from the conversation, so a question about a position and a request to update a watchlist can happen in the same chat with Claude.